**Why a new Cowork session on a computer can carry no content**

When a Cowork session on a user's computer exports OpenTelemetry events with no prompt text, response text or tool inputs, one possible cause is that it couldn't read the organization's saved selection as it started. That selection comes from the Content capture checkboxes in the Data and privacy settings, on Team and Enterprise plans where the checkboxes show. Whatever is saved at start time is what new Cowork sessions follow, and new chats can follow it as well. Sessions on a user's computer need Claude Desktop 1.26832.0 or later to follow the checkboxes.